**Decision guide: finding a person with Common Room's contact-research skill**

The contact-research skill, part of the Common Room plugin in Anthropic's knowledge-work-plugins repository, chooses its search according to what the user supplies. The first query goes to the Contact object through `commonroom_list_objects`.

| The user supplies | What the skill has Claude do |
|---|---|
| Email address | Filter `memberEmail` `eq` the full address, the most reliable option |
| Name and company | Filter `fullName` `like` the name and `companyWebsite` `eq` the company's domain, showing the matches if there are several |
| Name only | Filter `fullName` `like` the name; if several match, show a brief list and ask which |
| LinkedIn, Twitter/X or GitHub handle | Ask for an email, or a name and company, because no Contact filter takes a handle |

**If nothing matches.** Claude says, "Common Room doesn't have a record for this person." The search then continues in Prospector, the Common Room data the skill uses for people outside the workspace. Prospector can't be searched by email or profile URL, so a name and company are needed:

- Both were given: go straight to Prospector.
- Only an email was given: treat its domain as the company and ask for the name.
- Only a LinkedIn URL, a Twitter/X or GitHub handle, or a name was given: ask for the name and company.

**The Prospector search.** Claude queries `ProspectorContact` with `fullName` `like` the name and `companyDomain` `eq` the company's domain, and requests `title`, `companyName`, `seniority` and `linkedInHandle`. Several matches are shown to the user with a question about which person is meant. No match means Claude says so and offers a web search on the name and company. Reading Prospector adds nothing to the workspace.